**Dominated settings: a lesson using Claude research-agent data**

A setting is *dominated* when another one scores higher and costs less. Removing dominated settings shortens a model shortlist. Anthropic's November 3, 2026 DeepResearch Bench II results, over the 44 research tasks that every setting answered and the judge fully graded, give a practice set. Here they are ordered by token cost per task:

| Setting | USD | Score |
| --- | --- | --- |
| Claude Sonnet 5.5 `high` | $1.13 | 57.2% |
| Claude Fable 5.2 `low` | $1.50 | 54.5% |
| Claude Opus 5.5 `medium` | $1.68 | 59.6% |
| Fable 5.2 `medium` | $2.20 | 55.0% |
| Claude Fable 5.1 `low` | $3.85 | 60.2% |
| Fable 5.1 `medium` | $4.77 | 62.1% |
| Fable 5.2 `high` | $4.86 | 57.7% |
| Fable 5.1 `high` | $6.10 | 62.5% |

On these means, Sonnet 5.5 dominates Fable 5.2 at `low` and `medium` effort, and Opus 5.5 dominates it at `high`. Fable 5.2, run before its release, undercut Fable 5.1's cost at every level but scored 5.8, 7.0, and 4.7 points lower, with 95% intervals that all excluded zero.

Effort moved the two versions differently. From `low`, Fable 5.1 gained 1.9 points at `medium` (0.6 to 3.1) and 2.3 at `high` (1.3 to 3.3). Fable 5.2 gained 0.6 (-0.6 to 1.8) and 3.3 (1.7 to 4.9).

The ordering holds only for these 44 tasks. Fable 5.1 at `high` beat Sonnet 5.5 here by 5.2 points (4.0 to 6.5). With all 50 tasks counted and refused or stopped attempts scored 0, the margin fell to 0.2 (-5.5 to 5.9): 57.0% against 56.8%.